**HTTP 400 codes of Update RBAC Group Default Claude Code Managed Settings**

`POST /v1/organizations/claude_code/managed_settings/rbac_group_default` sets, replaces or clears the default Claude Code managed settings in the Claude Code Managed Settings API, which is in beta and available to Claude Enterprise organizations only. It lists five error codes with HTTP status 400, each given as the value of `error.details.error_code`:

- `cmek_feature_unsupported`
- `cmek_key_disabled`
- `request_body_timeout`
- `settings_document_limit_exceeded`
- `settings_history_limit_exceeded`